A team coordinator at a research nonprofit runs a script that asks a new analyst to join the group's Claude organization, sees a success message, and wonders whether the analyst is already in. The answer is in the `status` field of the invite object returned by the Claude API's Create Invite endpoint (POST `/v1/organizations/invites`). An example response includes:

```json
{
  "email": "user@example.com",
  "status": "pending",
  "type": "invite"
}
```

`pending` is one of four possible statuses: `accepted`, `deleted`, `expired` and `pending`. HTTP status 200 shows that the call worked, while `status` gives the state of the invite itself. A pending invite has consequences. It counts toward the member limit that Anthropic set for the organization, and a second invite to the same address fails with the 400 error `invite_already_exists`.